**I set `sandbox.enabled` in our Claude Code JSON in the Enterprise Admin Console, yet Bash commands that our hook approves still run unsandboxed. What did I miss?**

That key in the console's JSON doesn't turn the sandbox on. Two things do. You can list hosts in **Allowed egress hosts**, making sure there is no `*` entry, or you can turn the sandbox on in the computer's managed settings.

Even then, some hook-approved Bash commands run outside the sandbox, whichever setting turned it on. That happens on native Windows, on a computer where the sandbox can't start, and for any command that the developer excludes from the sandbox. Account for those three cases when you decide which commands your Claude Code hook answers `allow` for.